# How to search a repository for leftover Bedrock settings

After a port from Amazon Bedrock to Claude Platform on AWS, a text search finds the values that were missed. Both Bedrock integrations are covered here: `bedrock-mantle` (Messages API) and `bedrock-runtime` (InvokeModel and Converse).

**1. Search dependency manifests.** Any of these names marks a Bedrock SDK package: `anthropic[bedrock]` in Python, `@anthropic-ai/bedrock-sdk` in TypeScript, `Anthropic.Bedrock` in C#, `com.anthropic:anthropic-java-bedrock` in Java and `anthropic --features bedrock` in Rust. Go needs two patterns, since `bedrock-mantle` code imports `github.com/anthropics/anthropic-sdk-go/v2/bedrock` and `bedrock-runtime` code imports `github.com/anthropics/anthropic-sdk-go/bedrock`. A `bedrock-runtime` service may call Claude through the AWS SDK instead, and then none of these names appear.

**2. Search for `anthropic.claude`.** Hits such as `anthropic.claude-haiku-4-5` (`bedrock-mantle`) or `anthropic.claude-haiku-4-5-20251001-v1:0` with a `us.` or `global.` inference profile prefix (`bedrock-runtime`) are old Claude Haiku 4.5 IDs. The replacement is `claude-haiku-4-5`.

**3. Search signing code, URLs and IAM policies.** A SigV4 service name or IAM namespace of `bedrock-mantle` or `bedrock` becomes `aws-external-anthropic`. The host becomes `aws-external-anthropic.{region}.api.aws`, with Claude API paths shaped `/v1/{endpoint}`. Confirm that the policies also carry the two STS actions the platform requires.

**4. Check for the workspace header.** Inference and resource requests on Claude Platform on AWS require `anthropic-workspace-id`. Bedrock has no such header, so old code never sent it, and the migrated integration has to.

**5. Search secret names.** An Amazon Bedrock API key doesn't carry over. Key-based callers need a new Claude Platform on AWS API key, along with the IAM permissions to use it.